"The grinder sounds odd, and honestly I'm not sure we still want this thing." That note, sent to a company that leases coffee machines to offices, could be a repair, a cancellation or a complaint. The company's existing classifier drops such notes into "Miscellaneous", where an employee reads and reassigns them by hand.

Traditional machine learning systems often struggle with outliers and ambiguous inputs. They frequently misclassify them or default to a catch-all category, which is what the developer is seeing.

Ticket routing with Claude through the Claude API is a better fit for these messages. Claude's natural language processing lets it better interpret context and nuance in support tickets. The benefit is a potential one, with no guarantee for every message: it can potentially reduce the number of misrouted or unclassified tickets that require manual intervention.